**Q: I'm keeping an inventory of our Claude Enterprise plugins and keyed it on `name`, since names never change. Safe?**

That holds for only one kind of Plugin. In the Claude Plugins API, an organization-owned Plugin keeps the same `name` for its whole lifetime. A member-owned Plugin, one living in a member's personal plugin marketplace, is different: its `name` changes when the owner renames it in claude.ai, while its `id` stays the same. A `name` is also unique only within its own plugin marketplace. If your inventory includes member-owned Plugins, use `id` as the key so that a rename does not break the link.